An engineer is adding step-by-step reasoning to an inventory-forecasting tool and filling in the project's feature inventory. The template asks which models support the feature and how Claude Platform classifies its data handling.

The feature is adaptive thinking, in which Claude decides for each request whether to reason and how much. It is available on select Claude models, so she should confirm that her model supports it on the platform she calls. For data handling, adaptive thinking is eligible for zero data retention, with restrictions that apply to Covered Models. It is also eligible for HIPAA readiness. The applicable endpoint is `/v1/messages`. Her entry should keep the Covered Models qualifier next to the zero data retention status, since that eligibility carries restrictions.